**Q: Our agents use MCP tools, OAuth credentials, and Git repos on self-hosted Claude Managed Agents. Can the server end up calling arbitrary hosts for those?**

It calls only what you've approved. For MCP, the server connects to the MCP servers you allow. For the repositories that sessions use, it connects to the Git hosts you allow. For workload authorization grants, it contacts the OAuth authorization servers that you list.

Token endpoints are gated by the `mcp.allowed_hostnames` setting. That covers two kinds: the endpoints that your listed authorization servers name, and the endpoints that refresh `mcp_oauth` vault credentials. The server reaches either kind only when the host is in `mcp.allowed_hostnames`, so a token endpoint's host must appear there even if you already listed the authorization server.